**I invited the wrong person to our Claude API organization. I believe there's no way to withdraw an invite once it exists. True?**

That is mistaken, as long as the invite is still pending. Delete Invite deletes a pending invite, and Get Invite retrieves an invite by its ID if you want to look at it first. Both use the same path with different methods:

```
GET    /v1/organizations/invites/{invite_id}
DELETE /v1/organizations/invites/{invite_id}
```

Replace `{invite_id}` with the ID of the invite in question. To see all of the organization's invites instead of a single one, call List Invites with `GET /v1/organizations/invites`.